**Reference sheet: numbers that changed in Claude Code 2.1.271**

The table lists limits and intervals as they were set by Claude Code 2.1.271 on September 14, 2026.

| Item | Value in 2.1.271 | Before |
|---|---|---|
| Published artifacts a session watches at once | up to 10 | 5 |
| Medium dynamic workflow size guideline | 10 agents | 15 agents |
| Pricing `multiplier` | above 1 allowed, up to 10 | above 1 not supported |
| Monitor watch deadline | at most 30 minutes, 10 in `-p` runs | `persistent` option had no timeout |

The artifact figure applies to watching for republishes made somewhere other than the current session. Artifact display changed in the same release: Markdown files published as artifacts began to render as styled document pages that had a title header, document typography and syntax-highlighted code.

The workflow figure is a guideline for how many agents a medium dynamic workflow uses. Users on Pro plans saw a second change, since small became their default workflow size.

The `multiplier` exists in the `modelPricing` managed setting and in the `pricing` block of the Claude apps gateway. Values above 1 were added for organizations that mark up the rates they charge back to internal teams.

The Monitor deadline applied to every watch. Claude was notified to re-arm a watch, and the shorter 10-minute limit held for single-prompt runs started with `-p`.